**Leverage and BATNA in /demand-intake**

"Leverage and BATNA" is question 9 in the `/demand-intake` skill of Anthropic's claude-for-legal repository, which collects context before a demand letter is drafted. BATNA refers to a party's best alternative. The question asks what gives the sender negotiating power, whether contractual rights or factual, reputational or commercial leverage. It asks what happens if the recipient refuses: will the sender litigate, go public or accept a smaller outcome? It also asks for the recipient's likely best alternative, and the skill notes, "If they don't think we'll sue, the demand is weak."